"I couldn't find your brand guidelines" opens the message Claude is told to give when neither the session nor the local file holds any guidelines. Three routes follow. Pasting guidelines into the chat or pointing to a file is one. Running `/brand-voice:generate-guidelines` creates guidelines from documents or transcripts, and `/brand-voice:discover-brand` finds brand materials across the user's platforms. Work on the content waits until guidelines are supplied. This fallback is defined in brand-voice-enforcement, a skill in Tribe AI's Brand Voice plugin for Claude Cowork.